**Review notes: a trip-planning agent on the Claude API**

The change under review turns on adaptive thinking for an agent that calls flight and hotel search tools. Thinking is Claude's reasoning about a task, which the application receives in thinking blocks. There are four comments.

**Must fix: thinking blocks are dropped.** The loop rebuilds each follow-up request without the thinking blocks from the earlier response. Pairing adaptive thinking with tools is supported, whether the agent makes one call or several, but the application needs to pass the thinking blocks back correctly. Please check the loop against Anthropic's cookbook guide "Use thinking with tools".

**Should fix: the screen stays blank until the itinerary is ready.** A Claude API application can stream thinking summaries. The traveller would see a summary of Claude's thinking while it arrives, with the answer displayed after it. "Streaming thinking summaries" is the example to follow.

**Should fix: long runs of searches produce no message.** When the agent works through tool call after tool call without saying anything, the application can intervene. Keep a count of the silent tool-calling steps, and then send a turn-scoped system message that asks Claude for an update. Anthropic shows this pattern in "Reminding a quiet agent to send progress updates".

**Question: how was the effort level chosen?** The description gives no measurements. One way to get them is to take a single representative prompt, such as a three-city itinerary request, and send it at every effort level. Record the tokens used and the time taken for each run, and attach the comparison to this change.